Quality Supervisor, a plugin for Qase in the Claude marketplace, lists eight analysis components:

- `analyzing-change-impact`
- `analyzing-test-coverage`
- `analyzing-test-flakiness`
- `assessing-release-readiness`
- `linking-test-cases`
- `prioritizing-automation-candidates`
- `reporting-quality-pulse`
- `triaging-test-failures`

Each one handles a different QA task in a Qase project. The listing shows them alongside a Qase connector, the `/quality-report` command, `quality-supervisor` and a `PreToolUse` component.